The multiple comparisons problem, as the statistical-analysis skill in Anthropic's Data Analyst plugin explains it, is that some hypotheses will look "significant" by chance when many are tested. Testing 20 metrics at p=0.05 means about one will be falsely significant. The skill tells Claude to adjust with the Bonferroni correction, which divides alpha (the significance level) by the number of tests, or to report how many tests were run. Claude should also note when many segments were examined before one turned out different.